**Case study: speeding up an exact-answer science assistant**

A small company offers an assistant that answers hard technical questions, built as one Claude Opus 5.5 agent at `medium` effort on the Claude API. Most replies arrive promptly, but some run very long. Three engineers each bring a fix, and they consult Anthropic's measurements on the closest benchmarks: HLE (Humanity's Last Exam, expert-written questions with exact answers) and an internal set of 70 research-level physics problems.

Priya suggests `low` effort. It trimmed typical-task time by 30% on HLE and 47% on physics, at a loss of 3.4 and 14.0 points against `medium`. With many physics questions in their traffic, the second loss worries the group.

Marek suggests staying at `medium` and adding a time-matters sentence and an elapsed-time clock. That setup beat `low` by 2.5 points on HLE and 11.0 on physics, though its typical task lasted 1.2 to 3.2 times as long as at `low` across those two sets and the DRACO research benchmark. It speaks to their complaint about outliers: on HLE, average time fell 43% and average cost 37% because a few very long questions ended sooner. The quality effect there depends on the grader. Claude Opus 5 saw no clear change (0.9 points lower), whereas Claude Opus 4.6 measured 1.9 points lower (95% interval 0.2 to 3.7 lower).

Dana suggests a team whose lead can start helpers of the same model. Anthropic's runs say little about real delegation. With no cap on helpers and without the sentence and clock, the Claude Opus 5.5 lead started one in 13 of 1,479 HLE attempts, none of 280 physics attempts, and 5 of 300 on DRACO, so those results mostly reflect a lead working alone with team instructions and tools.

The group decides to try Marek's option on its own questions first.